**Q: We're building an internal inventory of our Claude API keys and I'm sketching the table columns. What fields do I get when I look one key up by ID?**

The lookup is the Admin API's Retrieve API Key endpoint, `GET /v1/organizations/api_keys/{api_key_id}`, which requires an Admin API key. Anthropic's example 200 response for it has eleven top-level fields:

- `id`
- `created_at`
- `created_by`
- `expires_at`
- `key_type`
- `name`
- `partial_key_hint`
- `principal`
- `scope`
- `status`
- `type`

In that example, `created_by`, `principal` and `scope` are nested objects, and the other eight are strings, so plan your columns with the nesting in mind. Leave out a column for the secret value, since the endpoint never returns it. The example shows only the truncated `partial_key_hint`.